Testing a new Claude skill, the written instructions Claude opens when a job matches, calls for a new chat. There Claude can't see your earlier work or the rules you discussed, and only the skill carries over. If memory is on, turn it off for that chat only before sending the first message. Then give Claude a different example with the trigger phrase, such as a second paragraph and "Edit it for clarity."